A domain entry in Claude Tag is a rule that names one or more hosts and either allows or blocks Claude's network requests to them. Entries belong to a Claude Tag Bundle, and adding them to a Bundle controls which services Claude can reach. The Claude Tag API, in beta and offered to Claude Enterprise organizations only, manages these entries.